**Q: Two things puzzle me about openshell-policy. How do I widen filesystem access, and how does anything learned in one session carry over to the next?**

In the openshell-policy reference (anthropics/claude-quickstarts), only network rules change mid-session, which is OpenShell's design. A filesystem change goes into `base.yaml` and requires a new signature. Carrying results across sessions relies on four things: a `policy.yaml` for each profile (kind of agent), the ledger, promotion of grants with session ids generalized, and `revoked.txt`. That last file ensures that what `shrink`, the step that revokes unused grants, has removed stays removed.